Elena builds a Model Context Protocol (MCP) server for her company's support desk. Agents look up tickets constantly, and she wants that one tool visible to Claude from the start, without Claude first having to find it. By default, Claude Code defers MCP tool definitions and discovers them on demand through tool search.

As the server's author, she controls a single tool's loading by setting `"anthropic/alwaysLoad"` in that tool's `_meta` object. This `tools/list` entry asks Claude Code to load it upfront:

```json
{
  "name": "search_tickets",
  "description": "Searches the ticket tracker by keyword",
  "_meta": {
    "anthropic/alwaysLoad": true
  }
}
```

Her value is a request rather than the final word. Whoever adds her server to Claude Code can set `alwaysLoad` for the whole server in their own configuration, and that setting can override what she chose.